Explaining a blind comparison between two skills requires the verdict, the evidence from each side and a place to put the result. The verdict arrives as `winner` ("A" or "B") and `comparison_result_path`, which points to the blind comparator's output JSON. The evidence arrives as four paths: `winner_skill_path`, `winner_transcript_path`, `loser_skill_path` and `loser_transcript_path`. The destination for the analysis is `output_path`. These seven parameters are passed in the prompt of the Post-hoc Analyzer agent in the skill-creator plugin.